`CLAUDE.md` in the `anthropic-sdk-typescript` repository sets three rules about option values. An on/off option accepts both values, which lets a caller turn a client-level setting off for a single request. The environment never overrides a value that the caller set on purpose, unless the caller asks for that. And when an option has a default, its doc comment says what the default is.